A general counsel at a furniture maker wants to hand first-pass contract reading to an AI tool, but she needs to know which parts of an agreement it examines in depth before she lets her team try it.

The /review-contract skill in the legal plugin of Anthropic's knowledge-work-plugins GitHub repository gives Claude detailed clause guidance for six areas: limitation of liability, indemnification, intellectual property, data protection, term and termination, and governing law and dispute resolution. For each area it lists key elements to review and common issues to watch for. She would start a review like this:

```
/review-contract <contract file or URL>
```

The skill assists with legal workflows but does not provide legal advice, so qualified legal professionals should review its analysis before anyone relies on it.